**I'd like to contribute an end-to-end test to the Claude Agent SDK for Python. Are there conventions I should follow so it fits in with the others?**

The README in `e2e-tests/` sets out five. Mark the test with the `@pytest.mark.e2e` decorator, and use the `api_key` fixture to ensure that an API key is available. Keep your prompts simple to minimize costs, because these tests make actual API calls to Claude. The test should verify actual tool execution, not just mocked responses. Finally, if it has any special setup requirements, document them in that same README. Tests carrying the marker are the ones selected by this command:

```bash
python -m pytest e2e-tests/ -v -m e2e
```